# How to plan a complex task locally and run it in a Claude Code cloud session

For a complex task, you can agree on the approach with Claude in your terminal and then hand the execution to a cloud session, which is a Claude Code session running on cloud infrastructure.

1. Start Claude Code in plan mode:

   ```bash
   claude --permission-mode plan
   ```

   In plan mode, Claude reads files, runs commands to explore, and proposes a plan before starting the work.

2. Once the plan satisfies you, save it to the repository, then commit and push. The push matters because the cloud VM clones the GitHub remote of your current directory at your current branch, so a commit that exists only on your machine isn't in the clone. The exception is the case where Claude Code uploads your local repository as a bundle instead of cloning.

3. Start the cloud session for autonomous execution:

   ```bash
   claude --cloud "Execute the migration plan in docs/migration-plan.md"
   ```

   `--cloud` handles a single repository at a time. The task runs remotely, and you can keep working locally while it does.

4. If you have other tasks, run `claude --cloud` again for each one. Each command gets a separate, independent session:

   ```bash
   claude --cloud "Refactor the logger to use structured output"
   ```

5. Open the session on claude.ai or in the Claude mobile app to check progress or interact directly. A question from Claude doesn't need an immediate reply. The session can sit idle, you can answer when you return, up to environment expiry, and the work continues from your answer.

6. When a session completes, create a pull request from claude.ai/code, or teleport the session (pull it into your terminal with `--teleport`) and keep going there.